An operations manager at a small IT services shop is reading through the sales tools her boss uses. She wonders whether the daily phone list ranks prospects by its own method or shares one with the rest of the toolkit.

It shares one. The `call-list` skill in Anthropic's Small Business plugin tells Claude not to rebuild lead scoring and to run the `lead-triage` skill workflow for the pull and the scoring. `lead-triage` owns five pieces: the HubSpot field list, the four-dimension scoring model, the note-body urgency fetch, the flat-score guard and the enrichment leg. After that workflow finishes, `call-list` adds its own step. It pulls email threads from Mail for each surviving lead, the last 3 emails per contact, and uses them for the talking points.